Hoping to send smaller requests, the developer of a parcel-tracking chatbot adds a helper that shortens long text in every stored message before the history goes back to the Claude API. Soon the request that follows a call to the courier-status tool begins failing.

The helper also touches Claude's thinking blocks, the content blocks of type `thinking` or `redacted_thinking` in the assistant message. An application that alters those blocks in the latest assistant message before returning them after a tool call gets a 400 `invalid_request_error`. Its message contains `` `thinking` or `redacted_thinking` blocks in the latest assistant message cannot be modified ``.

The helper has to skip that message altogether. The chatbot should send the entire assistant message back exactly as Claude produced it, then append the `tool_result` block that holds the courier's status.